**Debugging log: three mistakes in a Python script that reads Claude model metadata**

The script below calls the Claude Models API through the Python SDK, with `client` as the SDK client. It contains three separate faults.

```python
m = client.models.retrieve("claude-opus-4-8")
print(m["display_name"])                        # fault 1
print(m.capabilities.image_input.supported)     # fault 2
for model in client.models.list().data:         # fault 3
    print(model.id)
```

**Fault 1: `TypeError` on the first print.** The object that `retrieve` returns is not a dictionary. Each of its fields, including `capabilities`, is a typed attribute, and bracket access raises `TypeError`. Writing `m.display_name` yields "Claude Opus 4.8", and `m.id` yields "claude-opus-4-8".

**Fault 2: an unguarded `capabilities`.** This field holds either a typed object or `None`. The line works only in the first case, so it needs a guard before it walks down to the `.supported` flag at the leaf. The same caution applies one level deeper, because certain entries inside `capabilities`, for instance `context_management.compact_20260112`, can be `None` too.

**Fault 3: `.data` on the list result.** `client.models.list()` returns a page object that auto-paginates when it is iterated directly. The loop should run over that object, and `.data` should not be used.

The corrected script reads:

```python
m = client.models.retrieve("claude-opus-4-8")
print(m.id, m.display_name)

if caps := m.capabilities:
    print(caps.image_input.supported)
    if caps.context_management.compact_20260112 is None:
        print("compact_20260112 entry is None")

for model in client.models.list():
    print(model.id)
```